Two colleagues at a municipal software team have both been given access to Claude Code, Anthropic's AI coding agent. Renée avoids the command line when she can, while Olu rarely leaves it. Each wants to point Claude Code at the project they share, and there is a route for both.

Renée opens Claude Desktop, goes to the Code tab, where Claude Code is built in, and picks the repository. Olu moves into the repository in his terminal, where Claude Code is already installed, and starts it there:

```
cd <your-repo>
claude
```

From either starting point they can hand Claude a real task straight away, such as "walk me through how [module] works", with the module name filled in, or an error message from a bug they have been avoiding.